An on-call engineer at a freight brokerage wants to check an MCP tunnel's certificates from a terminal, without launching the team's existing management app. One shell command would do.

The app relies on List Tunnel Certificates, a deprecated Admin API beta endpoint, which curl can call directly:

```bash
curl https://api.anthropic.com/v1/organizations/tunnels/$TUNNEL_ID/certificates \
    -H 'anthropic-version: 2026-10-21' \
    -H 'anthropic-beta: mcp-tunnels-2026-05-19' \
    -H "Authorization: Bearer $ANTHROPIC_API_KEY"
```

She sets `TUNNEL_ID` to the tunnel's ID and `ANTHROPIC_API_KEY` to her credential, which is sent as a bearer token. The `anthropic-version` header is optional. The `mcp-tunnels-2026-05-19` beta header, together with the `org:manage_tunnels` scope, keeps existing integrations working during the migration window. After the window the endpoint will be removed, and new integrations should use `/v1/tunnels` on the Claude API.